The **Sign-in method** menu appears in one form of Claude's **Add custom connector** dialog, and it tells you where request headers go. To send a key to the MCP server, choose **API key** in that menu, enter the key, and select the header Claude sends it in under **Send as**. Any other header is added by clicking **Add extra header**, which is under **Other options**.